**Writing a runbook. What exact names does AWS use for the feature that lets us give customers zero data retention with Claude on Bedrock?**

On Amazon Bedrock, zero data retention (ZDR) for your end customers is delivered through an AWS trusted access program, and it goes by one name in the console and another on the command line. In the Amazon Bedrock console, open **Trusted access programs** and look for the card titled **Zero Data Retention for Platforms**. In the AWS CLI, the program's identifier is `anthropic-zdr-platform`. You pass it with `--program-identifier`, and the program commands run with `--region us-east-1`. This command, for example, shows an account's status in the program:

```bash
aws bedrock get-trusted-access-program \
  --program-identifier anthropic-zdr-platform \
  --region us-east-1
```